**Opting in to plain text through Claude Code settings**

To get Claude Code's plain-text rendering by way of configuration, a screen reader user adds one entry to their settings. That entry enables screen reader mode, in which the user can follow what Claude is doing without a terminal layout standing in the way. No flag or environment variable is needed with this approach. The key is `axScreenReader`, and it is given the value `true`:

```
"axScreenReader": true
```